To stop the prototype crew from editing the live team's instruction packs, the platform developer at an event-ticketing startup created two workspaces, "live" and "lab", in a single project on Claude Models on Google Cloud (Anthropic managed). A prototype engineer can still manage the live packs.

The packs are custom Agent Skills, reusable bundles of instructions for Claude. On this platform each Skill does belong to exactly one workspace, which makes the split look like a barrier. Access, however, comes from IAM roles, and an IAM role applies to every workspace in the Google Cloud project. Workspaces therefore don't separate who can read, use, or manage Skills. The fix is to divide at the project level: the developer sets up one Google Cloud project for the live team and another for the prototype crew, and keeps each group's Skills in its own project.